**A cache that keeps last quarter's code**

An agricultural equipment maker caches details of its claude.ai projects and refreshes an entry only when the modification time moves. A manager changes a project's cost code, and days later the cache still shows the old one.

A tag change might not change a project's `updated_at` in the Compliance API for Claude Enterprise. Follow tag changes through the `claude_project_tags_updated` activity in the Activity Feed.

That activity lists only the IDs of the tag keys that changed. It never includes a tag key's text or a value, so use it as the signal to refresh: call Get project details and read the current `tags` object. To turn a tag key ID into its text, get the tag key by its ID with an Enterprise Admin API key that has the `read:project_tags` scope.